For the launch of a new kids' edition, a trivia-game company opens a second Claude workspace. The question-writing job signs in without an API key, and its developer assumes that an identity belonging to the organization can work anywhere in it.

That assumption holds only for the default workspace. With Workload Identity Federation (WIF) on Claude Platform, a federated token acts as a service account, and the account must be a member of a workspace before its tokens can act there. Every service account is implicitly a member of the organization's default workspace. The kids' edition workspace, like any other, needs an explicit membership.

The Admin API manages those memberships at `/v1/organizations/service_accounts/{service_account_id}/workspaces`, which supports `GET`, `POST` and `DELETE`, with `DELETE` aimed at `.../workspaces/{workspace_id}`. The developer sends a `POST` there, authenticated with an `org:admin` OAuth token, to add the job's account to the new workspace.